Marta runs a small translation agency and has been testing agents through Amazon Bedrock. One trial session went badly, and she wants it gone for good rather than sitting among the ones she still uses.

The Claude API offers a beta endpoint for this, Delete Session (Amazon Bedrock). It permanently deletes a Managed Agents session. Marta calls it with the HTTP `DELETE` method and puts the session's identifier in the path:

```
DELETE /anthropic/v1/sessions/{session_id}
```

Because the deletion is permanent, she checks the identifier before sending the request. When the call succeeds, the endpoint answers with a confirmation object whose `type` is `"session_deleted"`, which tells her that the session has been permanently removed.